`analytics-usage-cost-2026-08-24` is the beta header for project and project tag reports in the Usage and Cost Analytics API. The usage endpoint and the cost endpoint accept an identical set of four forms, shown here with the sample key `cost_code` and value `CC-4410`:

| Form | Result |
| --- | --- |
| `group_by[]=claude_project_id` | A row per project |
| `group_by[]=tags.claude_project[cost_code]` | A row per tag value |
| `claude_project_ids[]=claude_proj_...` | Named projects only |
| `tags[claude_project][cost_code][]=CC-4410` | Usage with that tag value only |

The tag filter's key and value travel in the URL and can appear in request logs.